**I'm staring at two kinds of IDs, `spl_...` and `slir_...`. Which Python method wants which?**

In the Claude Enterprise Spend Limits API, they identify two different resources. A spend limit ID such as `spl_01AbCdEfGhIjKlMnOpQrSt` names a configured limit, and it goes to `client.beta.organization.spend_limits.retrieve` or `.delete`. An increase request ID such as `slir_01AbCdEfGhIjKlMnOpQrSt` names a member's request for a higher limit, and it goes to `retrieve`, `approve` or `deny` under `increase_requests`.

```python
import anthropic

client = anthropic.Anthropic()
limits = client.beta.organization.spend_limits

spend_limit = limits.retrieve("spl_01AbCdEfGhIjKlMnOpQrSt")
increase_request = limits.increase_requests.retrieve("slir_01AbCdEfGhIjKlMnOpQrSt")
```

Watch the two `retrieve` methods, since they share a name but expect different IDs. Both need `read:spend_limits` on your Enterprise Admin API key, while `delete`, `approve` and `deny` need `write:spend_limits`.